# Security Checklist for Hosts Implementing MCP Apps

A host that supports MCP Apps displays interactive UI supplied by Model Context Protocol servers, and some of those servers may be untrusted. SEP-1865 (created 2025-11-21, Final status), the proposal that defines the extension, says this situation calls for careful security consideration and proposes four mitigations based on its threat model. The questions below map onto them. The SEP is a historical record, so confirm exact requirements against the current specification.

**1. Is every piece of UI content sandboxed?**
All UI content runs inside sandboxed iframes whose permissions are restricted. Sandboxing is mandatory in this security model.

**2. Can the HTML be examined before it is shown?**
UI templates are predeclared as resources with `ui://` URIs, and tools refer to them through metadata. Because the template exists ahead of the tool call, the host has the opportunity to review its HTML content before rendering it.

**3. Can the UI's messages be logged?**
Everything the UI sends to the host goes through JSON-RPC, MCP's base protocol, and those messages are loggable. Routing the traffic through one such channel is what makes the communication auditable.

**4. Does the user get a say when the UI calls a tool?**
A UI can initiate tool calls. Hosts can require the user's explicit approval for those calls. The proposal phrases this as an ability that hosts have, so the host decides whether to ask.

These four items summarize the approach. The complete threat model analysis and mitigations are in the full MCP Apps specification, kept in the modelcontextprotocol/ext-apps repository.